**What should I do once the visual clicks?**

*Q: I spent some time dragging points on the regression plot Claude built, and the outlier thing finally makes sense. Is there a worthwhile next step, or am I done?*

Moving on is fine, but one more step is available in the same Claude.ai chat: ask Claude to write up what you now understand. The interactive visual exposed one gap, in your case why a single outlier shifts the whole fit. Putting that understanding into words often brings the next gap to the surface. Reading the write-up may show you a piece that still feels shaky, which gives you something specific to ask Claude about.